Two clusters, both operated in-house, power a regional newspaper's headline-suggestion tool. The older one runs SPIRE Agent for its pods, and the newer one has nothing of the kind. The developer wants both to call the Claude API and assumes one recipe must serve the pair.

Workload Identity Federation (WIF) offers a separate route for each self-managed Kubernetes cluster.

Where SPIRE runs, pods present JWT-SVIDs, the signed JSON Web Tokens that carry a workload's SPIFFE ID in `sub`. Register the SPIRE OIDC Discovery Provider URL as a federation issuer, write a federation rule that matches the SPIFFE ID, and fetch tokens with the audience `https://api.anthropic.com`. Anthropic also requires `iss` and `iat`. SPIRE takes `iss` from the `jwt_issuer` server setting and sets `iat` automatically.

Where SPIRE is absent, the cluster authenticates with its native projected service account tokens, following "Use WIF with Kubernetes".